Diagnose is Step 3 of the `/debug` skill, the structured debugging workflow in the Engineering plugin of Anthropic's knowledge-work-plugins repository. It follows Reproduce and Isolate and precedes Fix. The step consists of forming hypotheses and testing them, tracing the code path, and identifying the root cause. The skill's wording for that last item is "Identify root cause (not just symptoms)".